**Where does Claude Desktop look for its config on a Mac, and which one wins?**

Claude Desktop on macOS reads three locations, ranked as follows:

1. The machine profile, `/Library/Managed Preferences/com.anthropic.claudefordesktop.plist`, has the highest precedence.
2. The user profile, `/Library/Managed Preferences/<user>/com.anthropic.claudefordesktop.plist`, comes next.
3. Local user configuration, in `~/Library/Application Support/Claude-3p/configLibrary/`, has the lowest precedence.

The first two are the Managed Preferences locations that an MDM fills when it installs a `.mobileconfig` profile. For an MDM deployment, place the complete configuration in the machine profile so that all of the Mac's managed keys sit in one location.